Knowledge in Claude Mythos 5.2 is most extensive and reliable through June 2026. That month is the model's reliable knowledge cutoff, and it is also the model's training data cutoff, so the two dates coincide. The cutoff is several months earlier than the release of Mythos 5.2, which happened on November 9, 2026, for verified organizations only.